**A PDF report has no size switch**

When a PDF goes to Claude, the server turns its pages into images and picks the dimensions itself, leaving the developer no control over them. Setting a resize policy on the `document` block is not an option, as that block type doesn't take one. An image block placed within a document's content is another matter and can carry the policy in the normal way. The field involved is `transformations`, for example `"transformations": {"oversized_image": "error"}`, and in the Messages API it is a field of image blocks.